A consultant named Tomás has a small internal tool that sets up a separate space for each client team by posting to `https://api.anthropic.com/v1/organizations/workspaces`. His newest client uses Claude on Google Cloud, Anthropic managed, and he wonders how much of the URL has to change.

Two parts of the URL change for the Claude API's Create Workspace endpoint (in the beta API reference). The host becomes `claude.googleapis.com` in place of `api.anthropic.com`. A prefix also goes in front of the familiar path: `/v1/projects/<Google Cloud project>/locations/global/claudeOrganization/invoke`. The ending, `/v1/organizations/workspaces`, stays as it was.

```
Direct:       https://api.anthropic.com/v1/organizations/workspaces
Google Cloud: https://claude.googleapis.com/v1/projects/$ANTHROPIC_GOOGLE_CLOUD_PROJECT/locations/global/claudeOrganization/invoke/v1/organizations/workspaces
```

Tomás can therefore treat everything up to `invoke` as a configurable base and append the same path in both cases. `/v1` appears twice in the Google Cloud form. The bearer credential differs as well: Google Cloud uses a `gcloud` access token.